**Q: "Allow Claude Code metrics logging" is definitely on and has been for a week. The Console still shows nothing for Claude Code. Next step?**

Look for telemetry opt-outs, because a session that opts out stops reporting usage. Three variables do this:

* `DISABLE_TELEMETRY`
* `DO_NOT_TRACK`
* `CLAUDE_CODE_DISABLE_NONESSENTIAL_TRAFFIC`

Search your organization's managed settings for them, and ask your developers to check their own environments and Claude Code settings files as well. When you find one and want those sessions to report usage to the Claude Console, unset the variable.